**Q: If I've read this correctly, Insight Health needed a second agent next to Claude Tag to get at production data, and the two had separate permissions. Do I have that right?**

You do. Anthropic's September 2026 article on healthcare organizations described how Insight Health paired Claude Tag, which brings Claude into Slack, with Zeus, an agent the company built on the Claude Agent SDK, in its high-volume production alerts channel. Their access was deliberately different. Claude Tag saw the codebase and Linear, so it knew the code patterns and ticket history. Zeus ran on the company's Claude API organization covered by a Business Associate Agreement (BAA), so it could query production data, masking protected health information (PHI) before that data reached Slack.